# Troubleshooting: Claude changed something in Google Drive without asking

**Symptom:** Claude used the Google Drive connector to create a file, or to share, move, or trash a file it had created, and you never saw an approval request.

**If it happened in a conversation,** check **Permission mode**, if your message box has that setting. New conversations can start in **Auto**. In that mode, a Google Drive tool set to **Needs approval** can still run unprompted, because Claude has to ask only when an automated check flags the action as risky. The check isn't a guarantee and can miss risky actions. If you selected **Skip all approvals** in Cowork, you lost that check too. Switch the mode to **Manual**, which may read **Manually approve**.

**If it happened during a scheduled task,** look at the task itself. Each scheduled task has its own approval mode, so any task that uses Google Drive needs **Manual** selected if you want to approve its changes.

An earlier answer to a prompt can also be the cause. Choosing **Allow for all scheduled runs** when Claude asked lets later runs use that tool with no prompt. To take the approval back:

1. Open the scheduled task.
2. Set it to **Manual**.
3. Remove any approval listed under **Always allowed**.

**In either case,** review the connector's own settings. Go to claude.ai/customize/connectors/yours, select **Google Drive**, and look under **Tool permissions** for a tool set to **Always allow**, which Claude can use without asking. Selecting **Needs approval** again ends that permission.